**I only just learned that my company's Primary Owner can request my Claude data. Shouldn't I have been told about this at some point?**

Details about data access and control are shared with a member when their Claude for Work plan account is set up, on both Team and Enterprise plans. You would have received them at that stage.

To recap how the account works, the organization's designated Primary Owner manages your Work account and its data, can request data exports that may contain your conversations with Claude, uploaded files and usage patterns, and can remove your access if necessary. Your organization also determines which Claude services and features you can use. Further data privacy questions can go to your organization's account owner or owners.